**Refused before reaching a generous per-app amount**

Suppose a customer allows an app $1,000 USD a month while the organization as a whole is limited to $600 USD. That combination is permitted, since the per-app figure can exceed the organization-wide one. The app's billed requests can be refused with `linked_organization_spend_limit_reached` by either setting. The organization-wide figure is the **Monthly spend limit**, which covers all usage and is found at `https://platform.claude.com/spending/spend-limits`. The per-app figure is the spend cap of Linked billing, a Claude Platform feature in beta.